**startShareScreen and its companions (Zoom Video SDK for Web)**

`startShareScreen(canvas, options?)` starts screen sharing from `Stream`, the media object of the Zoom Video SDK for Web. `pauseShareScreen()`, `resumeShareScreen()` and `stopShareScreen()` pause, resume and stop the share without arguments, and all four methods return `ExecutedResult`. `isStartShareScreenWithVideoElement()` returns a boolean that indicates whether to use a video element or a canvas.

```typescript
const useVideo = stream.isStartShareScreenWithVideoElement(); // boolean
stream.startShareScreen(canvas);
stream.pauseShareScreen();
stream.resumeShareScreen();
stream.stopShareScreen();
```